**The environment selector at claude.ai/code**

The environment selector is where you add, edit, and archive Claude Code cloud environments, the configurations that cloud sessions run in. It is the first control in the row under the message box on the new-session screen at claude.ai/code. Completing web onboarding gets you to that screen. Environments you create are personal to your account, and shared environments created by an Owner appear alongside them in the selector.